A customer-managed key is your own encryption key for a workspace that uses Enterprise Frontier Safeguards (EFS), a beta feature on Claude Models on Google Cloud (Anthropic managed). Create it in Google Cloud KMS, then register it with Anthropic under **Encryption keys** on the Claude Console's Data retention page. Your storage bucket has its own key, which you create along with the bucket, and the customer-managed key must be a different one.